A hostname that doesn't exist and an address that isn't publicly routable produce the same message when delivery to an Anthropic telemetry destination fails: `invalid address`. Other example messages include `timeout`, `connection failure`, `TLS failure`, `temporary DNS failure`, `redirect (status 301)` and `HTTP error (status 503)`. The Anthropic Terraform provider's `anthropic_telemetry_destinations` data source reports the message for the most recent failure in the `last_error` field.